**Q: My understanding is that extension attrs can only hold short plain strings, so arrays are out. Is that right for the Claude Office add-in?**

That's right. Extension attrs are one of two ways to deliver per-user config to the Claude Office add-in, and you write them with `az rest PATCH` for each user. On Anthropic's app they carry only eight listed keys, and the values are flat strings of at most 256 characters.

The other way, per the claude-for-msft-365-install plugin's bootstrap guide, is a bootstrap endpoint. Instead of patching users one at a time, you write an HTTPS service that returns config for each user. Its response can carry any JSON, including arrays, nested values and base64.